**Design note: sizing images before they reach the Claude API**

**Context.** Our service attaches damage photos to claims requests, and the photos add heavily to input tokens.

**How the cost arises.** The Claude API turns images and PDFs into tokens according to pixel area, about one token per 28×28 patch. We pay for resolution regardless of how much useful detail the pixels hold.

**Decision.** Every image is downscaled before upload to the minimum resolution its task needs. The default bound is 1280×720, a safe setting that caps an image at ~1,200 tokens.

**Evidence.** The Claude Cookbook's cost optimization guide (August 9, 2026), whose default model was Opus, measured a 2048x1536 claim photo at 4,088 tokens and its 960x720 copy at 928 tokens. That 4x downsample was still enough for the model to tell whether a bumper was dented.

**Verification.** We check each resize with `client.messages.count_tokens` in the Python SDK, reading `.input_tokens` for the original and the smaller copy. The method also accepts `system` and `tools`, so the same before-and-after comparison works for the rest of the prompt prefix. `MODEL` is our model string.

```python
import base64, io
import anthropic
from PIL import Image

client = anthropic.Anthropic()

def image_tokens(img):
    buf = io.BytesIO()
    img.save(buf, format="JPEG")
    return client.messages.count_tokens(
        model=MODEL,
        messages=[{"role": "user", "content": [
            {"type": "image", "source": {
                "type": "base64",
                "media_type": "image/jpeg",
                "data": base64.standard_b64encode(buf.getvalue()).decode(),
            }},
            {"type": "text", "text": "Describe the visible damage."},
        ]}],
    ).input_tokens

photo = Image.open("assets/damage_photo.jpg")
thumb = photo.copy()
thumb.thumbnail((1280, 720))
print(image_tokens(photo), image_tokens(thumb))
```